**My accountant wants a close packet each month, plus quarterly tax numbers and a 1099 list. Does the Claude Small Business plugin help with that, and do I need to close the books myself before the tax part?**

Two skills in the Small Business plugin handle this. `/close-month` closes your books, updates your cash forecast and writes the close packet for your accountant, running `month-end-prep`, `cash-flow-snapshot` and `report-builder`. `/tax-prep` prepares your quarterly taxes or a 1099 list for your accountant. It begins by making sure your books are closed, running `month-end-prep` and then `tax-season-organizer`, so that check is part of the skill. Both skills ask for your decision between steps.